**When commerce agent evals run, and what each run decides**

The commerce-evals skill belongs to commerce-builder, a Claude Code plugin in the GitHub repository anthropics/commerce-agents for building shopping agents and merchant agents. The repository ships no eval harness, so each team writes its own suite of cases against its own catalog, orders and fixtures. The skill does prescribe a run pattern for that suite. It names four occasions, and each is paired with its own set of cases and its own deciding signal.

The first occasion is a merge. Whenever a change to the agent, a skill, a tool description or a fixture is merged, the regression set runs. Each case is tried several times, and the outcome is judged against a pass threshold set for that set.

The second occasion is work on a single flow, meaning one shopping or merchant flow of the agent. Only the targeted set for that flow runs. What counts is the failure set, the list of cases that did not pass, and it is read next to the previous run's failure set, which serves as the baseline.

Choosing or upgrading a model is the third occasion; the setting involved is the model fields described in the commerce-architecture skill. Here the whole suite runs, and the two failure sets are laid side by side to make the decision.

Production is the fourth. A sample of live traffic goes to a judge, the model that scores a rubric's PASS and FAIL conditions, and it is scored against the same rubrics the suite uses. The signal is the trend for each dimension, where a dimension is one quality being judged, such as whether a budget was respected.